A game studio shipped new instructions for its bug-triage assistant on Monday, and by noon the labels on new reports were worse. The developer's usual safeguard is keeping full duplicate assistants around as backups.

Agent versioning in Claude Managed Agents replaces those copies. Every update that changes an agent (its stored configuration) creates a numbered version, which brings three benefits. Reproducibility: a session, one stateful interaction with the agent, can be pinned to a known-good configuration. Safe iteration: updating doesn't break sessions already running on the old version. Rollback: when a new system prompt regresses, new sessions can be pinned to the prior version during debugging.

If version 3 was the last good one, the Python SDK's beta call is:

```python
session = client.beta.sessions.create(
    agent={"type": "agent", "id": agent.id, "version": 3},
    environment_id=environment_id,
)
```